**Which trigger the Claude Code CLI can attach**

Working in the Claude Code CLI, you can ask Claude to make a saved cloud scheduled task react to repository events such as pull requests. That is a GitHub trigger, and editing the task on the web adds it equally well. Making the task start from an authenticated HTTP request requires the web: go to claude.ai/code/routines during creation or editing, since the terminal offers no way to attach this kind or handle its token. This web-only kind is the API trigger. Cloud scheduled tasks in Claude Code are in research preview.